**Where a memory sits in its store**

Memories are arranged hierarchically inside a memory store, at locations such as `/projects/foo/notes.md`. Such a location is limited to 1,024 bytes and always has a leading `/`. Letter case matters, and no two memories in one store share the same location. The Anthropic Terraform provider reports this value through the read-only `path` attribute of its `anthropic_beta_memory` data source.